Structured outputs, the Claude Developer Platform feature that makes responses match a developer's JSON schemas or tool definitions, has three end results according to Anthropic: reliable output, reduced retries and a simplified codebase. Anthropic adds that such a codebase no longer needs failover logic or complex error handling. These claims come from its November 14, 2025 announcement of the feature.